Before a migration, an administrator at a property management company wants to export the text of several hundred stored notes. His script asks for the listing with text included, reads the first response, and writes out far fewer notes than he knows exist.

The beta memory store API on Amazon Bedrock caps such listings. A memory is a text document in a memory store, and the `view` query parameter controls whether responses include its `content`. With `view=full`, list operations return at most 20 items per page, so the export script has to read page after page until it has every item. List operations default to `view=basic`, in which `content` is `null`. If he only needs to know which memories changed, `basic` is enough for that, because `content_size_bytes` and `content_sha256` are always set on a memory.